Bubble's AI agent is powered by Claude and builds in Bubble's visual development language, the system through which people create apps on the no-code platform without writing code. Because the agent works in that same language, a user can move between AI chat and visual editing while launching and scaling an application.